**What kind of object does `MessageParam::with()` hand back in PHP now?**

*I dumped the result after upgrading and saw `UserMessageParam`. Did I call the wrong thing?*

That result is expected. In the Claude PHP SDK for API version `2026-10-21`, `MessageParam::with()` and `BetaMessageParam::with()` return the class that corresponds to `role`. Calls with named arguments need no edit. Positional calls do, because `role` moved ahead of `content`. You have two fixes for an old `MessageParam::with('Hello, Claude', 'user')`:

```php
// Swap the two arguments
MessageParam::with('user', 'Hello, Claude');

// Or use the role's class
UserMessageParam::with('Hello, Claude');
```

The `with()` method on a role's class has no `role` parameter at all.